The Activity Feed of the Claude Compliance API, served at `GET /v1/compliance/activities`, answers 403 to a Compliance Access Key (`sk-ant-api01-...`) that was created with neither `read:compliance_activities` nor `read:org_audit`. Scopes on the existing key can't be changed. Either create a new key that includes `read:compliance_activities`, or use a Claude Console Admin API key that carries the scope. An Admin API key created while the Compliance API was not enabled does not carry it.